Six separate jobs are divided among six skills in one Claude marketplace plugin. First-time setup goes to get-started, and work on content items goes to edit-content. Page structure belongs to build-pages, while models, fields and containers belong to content-modeling. Front-end work is handled by build-frontend, and on-brand copy by brand-voice. Together these six make up what is included in the Agility CMS plugin for Claude.